**Which key and scope can call Get Review Notice?**

*Q: What credentials for `GET /v1/compliance/review/notices/{notice_id}`?*

An Admin API key that has the `read:compliance_review_cases` scope can call it. That path is the Get Review Notice endpoint in the beta Compliance review part of the Claude API, and it returns one review notice, meaning a message from Anthropic to your organization such as a warning, a question, or a request to respond by a date. The scope name refers to review cases, and it is the scope named for reading a notice. The key goes in the authorization header:

```bash
-H "Authorization: Bearer $ANTHROPIC_API_KEY"
```

If the key can't list the notice you ask for, the endpoint returns a 404, exactly as it would for a notice that doesn't exist.